**A beta header that HIPAA-enabled organizations can't send**

Many Claude API features marked "No" for HIPAA can't be counted on to be blocked, but one beta header is rejected outright:

```
thinking-display-titles-2026-12-01
```

A `/v1/messages` request from a HIPAA-enabled organization that includes it gets a 400 error. The header belongs to thinking titles (`display: "titles"`), which qualify for zero data retention (Legacy ZDR and Enterprise Frontier Safeguards ZDR, in beta) while remaining outside HIPAA readiness.